**Claude Slides shortcuts compared: Mac and Windows**

Claude Slides, the deck template for Claude artifacts, uses some keys that differ by platform and many that don't.

| Action | Mac | Windows |
|---|---|---|
| Duplicate the object, or the slide when focus is in the thumbnails | Cmd+D | Ctrl+D |
| Bold, italic, underline on a text box | Cmd+B, Cmd+I, Cmd+U | Ctrl+B, Ctrl+I, Ctrl+U |
| Undo | Cmd+Z | Ctrl+Z |
| Redo | Cmd+Shift+Z | Ctrl+Shift+Z or Ctrl+Y |
| Zoom in, zoom out, fit to window | Cmd+Plus, Cmd+Minus, Cmd+0 | Ctrl+Plus, Ctrl+Minus, Ctrl+0 |
| Open a thumbnail's slide menu | Shift+F10 | Shift+F10 or the Menu key |

That slide menu includes "Move left" and "Move right," the keyboard way to reorder slides, along with "Duplicate slide," "Add slide after," "Skip slide," and "Delete slide."

Insertion keys match on both platforms: T for a text box, R for a rectangle, Shift+R for a rounded rectangle, O for an oval, D for a diamond, L for a line, and Shift+L for a connector. They don't work while you're typing or while focus is on the formatting toolbar or in the properties panel. The new object arrives selected and undo removes it, but a new text box opens for typing, so press Escape before undoing.

To present, Tab to "Present" in the toolbar, open its menu with Return (Enter on Windows), and press Return on "Present." Space, Page Down, or the Right or Down arrow advances; Page Up or the Left or Up arrow goes back. Home and End show the first and last slide, 1 to 9 jumps to that slide if it exists, and F toggles full screen. Escape ends the presentation and returns focus to "Present."